A court administration office has dozens of directory groups for ordinary staff. Its Claude for Government owner, Lin, has mapped an administrators group to **Owner** and is bracing for an afternoon of mapping every other group to **User**.

That work is unnecessary. A role controls whether someone can access the admin portal, and once an organization has a group-to-role mapping, every member linked to the directory gets their mapped role, or **User** if none of their groups is mapped. A Primary Owner is the exception. Lin's single mapping already gives unmapped staff the User role.

Before the first role mapping, the behavior is different: while an organization has no group-to-role mapping, members keep their roles unless a rule moves them to another organization. Adding the first mapping on the **Group mappings** page is what changes this.